An accounting team needs to match its internal records with Anthropic billing, while engineers at the same company want alerting, exact token counts beyond what response token counting gives, and a way to optimize prompt caching or particular prompts so that allocated rate limit capacity is used efficiently. Others want to monitor product performance or analyze data more deeply than the Claude Console allows. For Claude Console organizations, the legacy Usage and Cost API serves these needs, though new integrations should use the Usage and Cost Analytics API (beta).